Close is a listing in the Claude marketplace on claude.com. It connects Claude to Close CRM, and the listing states its purpose as letting Claude "securely access and act on your sales data." The connection runs through the Close MCP server, where MCP stands for Model Context Protocol. The listing page offers an "Add to Claude" button and names the tools that the server provides.